# Timeline: One Session Seen from the Client's Side

This walkthrough traces a Claude Managed Agents session (beta, `managed-agents-2026-04-01`) through a workflow run, the execution of a program that the agent wrote to divide work among agent threads. The client uses the Python SDK, and the session has a defined outcome.

**Step 1: connect.** The client calls `client.beta.sessions.events.stream(session_id)`. With the stream open, it sends its `user.message` through `client.beta.sessions.events.send(session_id, events=[...])`.

**Step 2: the run appears.** `workflow_run.created` lists `phases`. The client stores each `phase.name` under the key (run ID, `phase.id`).

**Step 3: a phase begins.** On `workflow_run.phase_started`, the client looks up `(event.workflow_run_id, event.workflow_run_phase_id)`. A match prints the name, and a miss prints the phase ID itself.

**Step 4: a thread needs a custom tool.** `agent.custom_tool_use` arrives while other threads are busy, so the session still shows `running`. The client answers at once, because the thread is already waiting. An idle with `requires_action` would come only when no thread is working and a thread waits on the client.

**Step 5: a quiet gap.** No thread is working and none waits on the client. The run is still running, so the session is expected to remain `running`.

**Step 6: the run ends.** Up to `workflow_run.status_ended`, no outcome evaluation could start, since an open run blocks it whether the run is running or idle. The turn where the agent reads the result can start the evaluation.